**Q: I've been playing with one of Claude's beta features for a while, and I could swear it doesn't work quite the way it did when I started. Am I imagining things?**

Probably not. With Claude features labeled beta or research preview, the two labels Anthropic uses for features that aren't yet generally available, the experience may change. Anthropic iterates on them based on two inputs: how the features are actually used and what it hears from the people using them. Of the two kinds, research preview features are earlier in development and more likely to change significantly, while beta features are further along but still being refined. If you have a view on a change, you can share feedback with Anthropic's Support team.